**New admin here. I need a site to be off limits both when Claude runs shell commands and when it fetches web pages. Our Claude Code sessions go through a self-hosted Agent Proxy. Where should the block go?**

Put it at the proxy, and keep your runners under the runner egress rule. That combination covers shell commands and Claude's WebFetch tool, which fetches web content.

Relying only on `deniedDomains` in Claude Code's sandbox settings is not enough. The sandbox lists govern sandboxed shell commands, so WebFetch can still get to the site if the proxy allows it.

At the proxy, use a request hook, or verify that no Claude Tag bundle or directly added connector or domain allows the host, including via a wildcard. Some hosts, like the Anthropic hosts allowed by default, are reachable without a bundle.